**claude.ai/gift/redeem**

claude.ai/gift/redeem is the web address where a Claude gift subscription can be redeemed directly. The recipient visits the page and enters the gift code. It is an alternative to opening the gift email or link and clicking "Redeem your gift." Because Claude gift subscriptions can only be redeemed on the web, the code is entered there and not in the Claude mobile app.